**Passthrough user profiles and conversation continuity on the Claude API**

A user profile identifies one end customer's traffic to Anthropic through a `uprof_` ID sent with each request. A profile whose `access_type` is `passthrough` suits a company that buys API access from you. Such an ID belongs on every request of a conversation, unchanged from the first turn to the last. Three things are affected when a conversation moves between a `passthrough` ID and a different ID, or between that ID and none.

The first is reasoning. Thinking blocks hold the reasoning from earlier turns. After a switch, the API can drop those earlier blocks, the same treatment it gives to blocks from another account. In a conversation with `claude-opus-5-6`, for example, the model then writes its next answer without the dropped reasoning.

The second is measurement. A token counting request can leave those same blocks out of its count. The remedy is to send the conversation's ID on token counting calls as well as on Messages calls.

The third concerns message threads. If the conversation runs in a message thread, a request to continue that thread after the switch returns a `404` error. The SDK thread helper responds by replaying the conversation in a new thread.

One switch comes with adoption itself. A customer's conversations that began before you sent any ID move from no ID to the `passthrough` ID the first time you include it. Dropped thinking blocks, counts that omit them, and `404` responses on existing threads are all expected at that point. They are no reason to hold the ID back: send it anyway, and keep it the same on later turns.